Before every agent run, Yusuf copies his website's whole source folder to a backup directory, so that he can go back if Claude's edits turn out badly. The pile of dated copies is getting hard to manage.

The Python Agent SDK has a feature for this called file checkpointing, which tracks file changes so that they can be rewound. It is off unless requested: `enable_file_checkpointing` in `ClaudeAgentOptions` is a `bool` that defaults to `False`. Yusuf switches it on when he builds the options for the session:

```python
import asyncio
from claude_agent_sdk import ClaudeSDKClient, ClaudeAgentOptions


async def main():
    options = ClaudeAgentOptions(enable_file_checkpointing=True)

    async with ClaudeSDKClient(options=options) as client:
        await client.query("Restyle the navigation bar")
        async for message in client.receive_response():
            print(message)


asyncio.run(main())
```

Setting the option to `True` enables the file change tracking used for rewinding.